Every evening, a veterinary clinic's Go program drafts appointment reminders through the Claude API. Its author wants to pass along one setting that `anthropic.MessageNewParams` has no field for, and has started rewriting the call by hand with `net/http`.

That rewrite is unnecessary. The Anthropic Go SDK is typed around the documented API, yet it can still send undocumented parameters through request options, which are extra arguments from the `option` package. The choice depends on where the parameter travels. Use `option.WithQuery()` for the URL's query string, and `option.WithJSONSet()` for a JSON body.

```go
message, err := client.Messages.New(context.TODO(), anthropic.MessageNewParams{
	MaxTokens: 1024,
	Messages: []anthropic.MessageParam{
		anthropic.NewUserMessage(anthropic.NewTextBlock("Write a checkup reminder.")),
	},
	Model: anthropic.ModelClaudeOpus5_6,
}, option.WithJSONSet("my_setting", "value"))
```

Here `my_setting` is a placeholder name. The rest of the request keeps its typed form, and only the extra parameter goes through the option.